A travel-planning service adds a second hosted provider, for hotels, beside its existing flights provider. The developer pastes in the new address, leaves the tool settings untouched, and the request stops passing validation.

The cause is a pairing rule in the MCP connector, the beta Messages API feature for remote Model Context Protocol servers. The API checks both directions. Each `mcp_toolset` entry must have an `mcp_server_name` that matches a server in `mcp_servers`. Each server in `mcp_servers` must be referenced by exactly one toolset, which rules out both zero and two. The fix is one toolset per server:

```json
{
  "mcp_servers": [
    {"type": "url", "url": "https://flights.example.com/sse", "name": "flights-mcp"},
    {"type": "url", "url": "https://hotels.example.com/sse", "name": "hotels-mcp"}
  ],
  "tools": [
    {"type": "mcp_toolset", "mcp_server_name": "flights-mcp"},
    {"type": "mcp_toolset", "mcp_server_name": "hotels-mcp"}
  ]
}
```